**`oauth.json` in the MCP Inspector**

`~/.mcp-inspector/storage/oauth.json` is the default file where the MCP Inspector, a tool for connecting to and testing Model Context Protocol servers, keeps its non-secret OAuth state. It holds discovery metadata, PKCE verifiers, the granted scope and public client ids. Entries are keyed by canonicalized server URL, and the file is written owner-only. The web, CLI and TUI clients all resolve its path in one order:

1. `MCP_INSPECTOR_OAUTH_STATE_PATH`
2. `<MCP_STORAGE_DIR>/oauth.json`
3. `~/.mcp-inspector/storage/oauth.json`

Tokens and other secrets are kept in the secret store, not in this file.